Mornings go to Claude Code and afternoons to the `ant` CLI for a developer of a fitness-coaching app, whose agents live on a self-hosted Claude Managed Agents server. He has logged in with `cma-server-admin login`, which wrote the `cma-server` profile, and wants to know which commands need it.

In the terminal kept for the server, he first sets the base URL:

```bash
export ANTHROPIC_BASE_URL=https://cma.example.com
```

From then on, `ant beta:worker` commands reach his server through the variable. For other `ant` commands, he passes `--profile cma-server` so that they use his login profile.

Because he also uses Claude Code, he checks that some other profile is the default. If `cma-server` were the default, Claude Code could send his token to the Claude API. He also runs Claude Code outside that terminal, since it reads the same variable.